**First step for turning .claude/ into a plugin?**

*Existing `.claude/` setup, want a Claude Code plugin. What do I create first?*

Begin with the plugin's directory and its manifest, the JSON file that names the plugin. From the project root (the directory containing `.claude/`), make the plugin folder next to `.claude/`, with a `.claude-plugin/` folder inside it:

```bash
mkdir -p my-plugin/.claude-plugin
```

Then write the manifest at `my-plugin/.claude-plugin/plugin.json`. A starting version looks like this:

```json
{
  "name": "my-plugin",
  "description": "Migrated from standalone configuration",
  "version": "1.0.0"
}
```

With that structure in place, you can copy your existing commands, agents and skills into `my-plugin/` and move your hooks over.